Being signed in to Claude Code isn't enough for Remote Control if another credential takes precedence over your claude.ai login. Three can do so: the `ANTHROPIC_API_KEY` variable, the `ANTHROPIC_AUTH_TOKEN` variable, and the `apiKeyHelper` setting. Look for the two variables in both your shell environment and the `env` block of your settings files and delete them there, or delete the helper setting. Also run `claude auth login` in your shell, and restart Claude Code once the credential is gone. You'll recognize this situation by the text `Remote Control requires claude.ai subscription auth.`, which is followed by the credential in use.